**Some cases in my Claude eval fail on every attempt. Those are the hard ones, so they're the most valuable to keep when I trim, correct?**

Not for comparing rounds. A case that always fails gives the same result whichever variant you test, and so does a case that always passes. Neither tells you anything from one improvement round to the next. Rank the cases from your pilot run by signal instead, using three measures: cross-rep score variance (how much a case's score moves across repetitions), distance from the median, and judge disagreement where a model does the grading. Keep the top K of that ranking for the iteration loop. The dropped cases return when the full set runs on the baseline and on the final winner.